An HTTP 400 carrying error code `-32020` is what an MCP server following the current specification returns when a Base64-wrapped header value is badly padded. Compare the valid `=?base64?SGVsbG8=?=` with `=?base64?SGVsbG8?=`, where the `=` padding after `SGVsbG8` is gone. Rejecting the second form is mandatory for the server, while an intermediary in front of it is allowed, but not required, to answer with a 400. The code is named `HeaderMismatch`, and the rule comes from SEP-2243 (Streamable HTTP transport, created 2026-02-04), whose text lists the older number `-32001`.